**When the `scope` field has no effect on GitHub permissions**

An admin who edits `scope` in Claude Desktop's local GitHub connector entry and sees no change in permissions should check what kind of app `clientId` refers to. Claude Desktop on third-party inference accepts two kinds there. With one of them, the app registration itself defines the permissions, `scope` is disregarded, and the app must be installed in the places where users need access. That kind is a GitHub App, which works as a substitute for an OAuth app once its client ID is placed in `clientId`.